**Can the Claude Code sandbox police network access but leave the filesystem alone?**

*My build scripts read and write all over my disk, so isolating the filesystem gets in my way. I still want limits on what sandboxed commands can reach over the network. Is it all or nothing?*

No, the two can be separated. Claude Code 2.1.216, released July 20, 2026, added the `sandbox.filesystem.disabled` setting. It skips the sandbox's filesystem isolation while keeping network egress control, meaning control over outbound network traffic. With it, you give up the filesystem isolation and keep the network side of the sandbox in force. The setting arrived in 2.1.216, so confirm your installed version before relying on it:

```
claude --version
```